The kiosk at a ski resort runs on Java and must answer guests who ask about conditions and the total of two lift passes in one question. Its developer has both functions wrapped and needs the request that offers them to Claude together.

The Java SDK's tool runner (beta) executes tool calls automatically. Every `BetaRunnableTool` joins the request through a separate `.addTool(...)` call on `MessageCreateParams.builder()`. That builder must be the beta one, from `com.anthropic.models.beta.messages`. `BetaRunnableTool` and `BetaToolRunner` are imported from `com.anthropic.helpers`, and `AnthropicOkHttpClient.fromEnv()` creates the client.

```java
import com.anthropic.helpers.BetaRunnableTool;
import com.anthropic.helpers.BetaToolRunner;
import com.anthropic.models.beta.messages.MessageCreateParams;
import com.anthropic.models.messages.Model;

AnthropicClient client = AnthropicOkHttpClient.fromEnv();

BetaToolRunner runner = client.beta()
    .messages()
    .toolRunner(MessageCreateParams.builder()
        .model(Model.CLAUDE_OPUS_5_6)
        .maxTokens(1024)
        .addUserMessage("How is the weather in Aspen? Also, what's 89 + 64?")
        .addTool(getWeather)
        .addTool(calculateSum)
        .build());
```

Here `getWeather` and `calculateSum` are the two `BetaRunnableTool` objects defined beforehand.